Midway through a site visit, a construction project manager named Rosa gets a message from her assistant app about a routine note from a lumber supplier. Nothing in it changed. Her first impulse is to type "stop sending these," though some supplier notes really do matter.

With Claude Duet (research preview), the proactive agent that messaged her, a better reply gives the reason along with the preference. Claude Duet can save notes about her preferences and becomes more tuned to her over time, and context or rationale lets it judge future cases. Rosa can write: "This could have waited until the morning brief. Vendor updates only matter to me when a date or a price changes." The morning brief is the short daily message Claude Duet sends about her most important email and calendar items.